Following a teammate's written steps, an intern on a campground-reservation chatbot reaches "select Discover, then Models" and can't match it to the screen. The left pane shows other labels, and the intern suspects a permissions problem.

The portal layout is the thing to check first. The Microsoft Foundry portal has a **New Foundry** toggle, and the teammate's steps describe the layout with the toggle on. With it off, the portal uses the classic layout, where the same jobs have different entry points:

- To find and deploy a Claude model, open **Model catalog** in the left pane.
- To view deployments and their endpoint details, open **Models + endpoints**, listed under **My assets**.

The intern can work from those classic menus or turn the toggle on and follow the teammate's steps as written.